**Where does the Cloudinary plugin get its answers about Cloudinary features? Docs change.**

The Cloudinary plugin for Claude includes a documentation skill that fetches live Cloudinary docs. According to the plugin's listing in the Claude plugin marketplace, this is so responses "are always accurate and backed by official references"; that accuracy claim is the listing's own. In practice you can ask for documentation directly, for example with "Show me the Cloudinary docs for video transcoding options", which is one of the sample requests the listing gives.